**`daemon_unverified` in `mcpdo`**

`daemon_unverified` is the error that `mcpdo`, the experimental MCP client in `@modelcontextprotocol/inspector`, gives for a daemon from a release that predates its token check. In that check, the `mcpdod` daemon must prove that it holds the daemon token before `mcpdo` sends anything, so an impostor on the daemon's socket or pipe receives nothing. `mcpdo daemon stop` can't reach such an old daemon. End it with Task Manager on Windows, or elsewhere with:

```bash
pkill mcpdod
```